"What If the Refiner Built This", a Claude marketplace plugin by Lex from SigmaStudioz, is aimed at things that already work. Its listing states the goal as making such a thing "quicker, clearer and harder to get wrong for the person who uses it." The plugin also has a reviewing role: when a user asks to have the Refiner take a look, it gives what the listing calls a plain-verdict review.